No beta header is required to have Anthropic's infrastructure run code, fetch pages, search the web or search tools in a Claude API request. Running code is the job of `code_execution_20250825`, `code_execution_20260120` or `code_execution_20260521`. Fetching belongs to `web_fetch_20250910`, `web_fetch_20260209`, `web_fetch_20260309` or `web_fetch_20260318`. Searching the web uses `web_search_20250305`, `web_search_20260209` or `web_search_20260318`, and tool search uses `tool_search_tool_bm25_20251119` or `tool_search_tool_regex_20251119`. All four are server tools, and which models accept them depends on the tool and its version.